**Q: My Windows app records mono raw PCM from the Zoom Video SDK, and I'd like a WAV file instead. I believe a single FFmpeg command can do that, as long as I describe the input format. Am I on the right track?**

You are. The Raw Audio Capture example in the Zoom plugin (Anthropic's knowledge-work-plugins repository) converts a mono capture named `audio.pcm` to `output.wav` like this:

```cmd
ffmpeg -f s16le -ar 32000 -ac 1 -i audio.pcm output.wav
```

The format flags come before `-i audio.pcm` and match the SDK's raw audio: `-f s16le` is signed 16-bit little-endian PCM, `-ar 32000` is the 32000 Hz sample rate, and `-ac 1` is one channel. For a stereo capture, change the channel flag to `-ac 2`.